C2, in Claude for Manufacturing's `rfq-to-quote` skill, means a model built from the drawing in a fresh new document. A path B line falls back to it when the prior model is not on file, cannot be found or cannot be opened, has unresolved unsaved changes, a drawing change is not a driving parameter, regeneration failed, or the read-back does not match the drawing. The geometry estimate then carries:

```
geometry_path: C2
origin: built_from_drawing
base_model_ref: null
```

The fallback and its reason come first in `questions_for_estimator`, to be seen at Gate 3. Having no Fusion at all is not this fallback; it leads to a hand-entered feature list from the drawing or no design step.